# Response reference: scan-related results when choosing a plugin's served version

In a Claude Enterprise organization, `POST /v1/organizations/plugins/{plugin_id}` chooses the served version, the one members receive. While content scanning (an organization setting in claude.ai) is on, the target version's `content_scan` decides what this Plugins API request returns. It also decides whether members can get the plugin while that version is served.

**Allowed.** The scan is `completed` with `assessment` `pass` or `warn`, or `content_scan` is `null` because the version was never scanned, for example when it was stored before scanning was turned on. The scan does not withhold the plugin, but installation settings must still make it available to members.

**`409 scan_pending`.** The scan's `status` is `processing`.

**`400 scan_failed`.** The scan is `completed` with `fail` or `unknown`, or it is `errored` with any `reason` except `scan_unavailable`. In these states, and during `processing`, a served version is withheld from members, and no earlier version stands in for it.

**A recheck.** When `status` is `errored` and `reason` is `scan_unavailable`, the request checks the scan again and responds according to the new result. `503` means the result remains unavailable, and `400 scan_failed` means the scan could not run. The response does not show whether members are denied the plugin in this state.

**Where to look first.** The plugin object reports only the served version's scan. For a fresh upload, or for a version waiting on its scan before being served, call `GET /v1/organizations/plugins/{plugin_id}/versions/{version}`.

**Side effects of success.** A successful request pins the plugin permanently and cancels any wait. An API upload that becomes the served version cancels a wait too, and the version that was waiting is then served only if someone chooses it.